**`resources[]` and memory stores (Managed Agents on Amazon Bedrock)**

`resources[]` is the array on a Managed Agents session through which a memory store gets attached to that session on Amazon Bedrock. A memory store, or `memory_store`, is a named container for agent memories; in the beta API it appears as a `BetaManagedAgentsBedrockMemoryStore` object with an ID that begins with `memstore_`. Attaching the store to a session goes through this array.